`Get` and `List` on `client.Beta.Organization.ConnectorRequestBlocks` are the beta read methods for connector request blocks in the Anthropic Go SDK. `Get` takes a `directoryConnectorID`, calls GET /v1/organizations/connector_request_blocks/{directory_connector_id} and returns `*anthropic.BetaConnectorRequestBlock`. `List` calls GET /v1/organizations/connector_request_blocks and returns `*pagination.PageCursor[anthropic.BetaConnectorRequestBlock]`. The example assumes `client` is the SDK client and `ctx` is a `context.Context`:

```go
var getParams anthropic.BetaOrganizationConnectorRequestBlockGetParams
block, err := client.Beta.Organization.ConnectorRequestBlocks.Get(ctx, directoryConnectorID, getParams)

var listParams anthropic.BetaOrganizationConnectorRequestBlockListParams
page, err := client.Beta.Organization.ConnectorRequestBlocks.List(ctx, listParams)
```